**Q: New admin here. How does Claude Desktop log in to Google for the Anthropic-managed Claude service, and which way should I pick?**

Claude Desktop on 3P (set up for third-party inference) gets Google credentials for Claude Models on Google Cloud (Anthropic managed) through one of four methods:

- **In-app Google sign-in** fits when users have their own Google accounts and you don't want to install tools or distribute a credentials file. It needs Claude Desktop 19.28495.1 or later.
- **gcloud sign-in** fits when users have the gcloud CLI and their own Google accounts.
- **A credentials file** fits when you distribute a Google credentials file to devices.
- **A helper script** fits when your own tooling gets Google access tokens.

With the first three you list the models, and with a helper script Claude Desktop finds them.